A production-quality result at Balyasny Asset Management needs two components, Charlie Flanagan said in September 2026. One is the harness the firm built, which supplies workflow design, access to approved data and tools, retrieval context, permissions, monitoring and controls for human review. The other is the model that does the reasoning, synthesis and multi-step problem-solving, a role the Chief AI Officer assigned to Claude Fable 5.